A closed update-time window cannot be requested from the Claude Compliance API's remote session list, because `GET /v1/compliance/apps/sessions/remote` offers neither `updated_at.lt` nor `updated_at.lte`. A client can state only where the range of cloud-run sessions starts, using `updated_at.gte` or `updated_at.gt`. Even those lower bounds cause a 400 under the default order, so the request must also set `order_by=updated_at`.